Hours after fixing a broken launch script, Lucas still sees three Claude Code sessions marked as unable to start. He is the DevOps contractor for a retail chain and suspects that his fix didn't take.

The fix may be fine. In a Claude Code self-hosted environment (public beta, Team and Enterprise plans), the orchestrator starts runners as sessions queue, and `claude_code_self_hosted_orchestrator_queue_circuit_broken_sessions` counts sessions blocked from spawning. A blocked session doesn't clear on its own. It stays blocked until a user sends it a new message or an Owner retries it from the environment's **Activity** tab, so the count can remain above zero after the cause is gone.

Lucas can ask the affected users to send a message, or ask an Owner to retry the sessions. The series should have an alert whenever it is above zero:

```
claude_code_self_hosted_orchestrator_queue_circuit_broken_sessions > 0
```